**Q: If I bolt a 4-hour look-back onto my existing full Compliance API Activity Feed ingester, can I skip the daily sweep? It feels redundant for Security posture events.**

Add both, because they cover different delays. Security posture activities (`org_security_control_attestation_updated`) can become queryable late, with a `created_at` already in the past.

- **The 4-hour re-read** happens on every run, for example every 5 minutes. Set `created_at.gte` to 4 hours before the run starts.
- **The 15-day re-read** happens once a day, using the same loop with the longer window. It reads an activity that becomes queryable up to 14 days after its `created_at`, and it reads what was missed if runs failed or stopped for longer than 4 hours.

Consecutive runs overlap, so deduplicating on the activity `id` is required.